**Q: Reviewing a PR on Anthropic's TypeScript SDK, I noticed it never checks the shape of the API response. Should I raise it, maybe as a gentle robustness suggestion?**

In most cases, no. REVIEW.md in anthropic-sdk-typescript tells reviewers not to report a missing runtime check of an API response, a missing runtime type check of input the caller's types cover, or missing client-side validation. It also says not to suggest one as an idiom or for robustness.

There are two exceptions. One is a value that decides a security or permission question. The other is reading into an error body that may not be an object, where that read would otherwise throw, though the fields it reads still pass through as-is.